**Calling the Claude API from Python code**

A developer whose application is written in Python and who wants it to talk to Claude can reach the Claude API through a library made for that language. That library is the Anthropic SDK for Python. Its purpose is to give Python applications access to the Claude API, so a script or service can send a message to a Claude model and read the reply as part of its own code.